The `attested_by` field in the Compliance API Security posture endpoint response holds the user ID of the person who attested to a control, in the cases where the endpoint returns that field. An attestation is a person's recorded statement of how the organization stands on a control. Reading `attested_by` takes a key with both `read:compliance_org_data` and `read:compliance_user_data`, or a key with `read:org_audit`. Such a key can read it even for attestations made before you had access.